**Linked billing and promotional credit**

Linked billing charges an app's Claude API requests to a customer's own Claude organization. It is a Claude Platform OAuth feature, still in beta, and it doesn't accept every kind of credit. Some of Anthropic's promotional credits can't pay, among them the monthly API credits included with Claude Max, Ultra, and Team plans. Credits granted by Anthropic's partner, VC, and startup programs are ineligible too. Credit bought in the Claude Console for the billed organization does pay for these requests.